A statistics instructor uses Anthropic's AI Fluency Index (February 2026) as a class exercise on selection bias. One student objects that throwing out short chats could have hidden skilled behavior and reshuffled the results. The study checked this. It had used a screener, a filter that removed greetings, single-word exchanges, test messages, and pure chitchat from the Claude.ai sample. A manual review of 200 chats that were screened out indicated that chats of this nature did not qualify for any of the AI fluency indicators. On that basis, Anthropic is confident that the screener did not influence the relative rankings of the behaviors it observed. The instructor can have students note the exact scope of the claim: it rests on 200 manually reviewed chats, and it concerns how the behaviors rank against one another.